At five each morning, a ski resort's laptop is supposed to wake up and launch the agent that writes the snow report. Twice this month the laptop was unplugged and guests got no report. The developer wants the daily start to stop depending on that machine.

Scheduled deployments in Claude Managed Agents do the job. A scheduled deployment runs an agent on a cron schedule, the format for describing recurring times such as a fixed hour every day, so that the agent starts sessions by itself. The resort sets up a scheduled deployment for its snow-report agent with an early-morning schedule. Each session then begins when the schedule comes due, with no laptop script or staff member needed to kick it off.